**I assumed that setting the stream idle timeout to 600 means Claude Desktop waits ten minutes in total. My LLM gateway is sending pings and sessions hang on longer than that. Why?**

The value is added time, not the total. While your gateway sends keep-alive pings on a streaming response, either SSE `ping` events or `:` comment lines, a session in Claude Desktop on third-party (3P) first waits at least about five minutes for model output. It then waits `inferenceStreamIdleTimeoutSec` seconds more. With 600, that comes to at least about fifteen minutes.

The key is for the gateway provider only. On the Code tab, 16 minutes of silence ends the session, so values above 900 change nothing further on that tab.